**`admin.blocked_message` (Claude apps gateway)**

`blocked_message` is optional text in the `admin` block of a Claude apps gateway's `gateway.yaml`. The gateway appends it verbatim to the `429 billing_error` that a developer sees when a spend limit blocks them. Because nothing is reworded, write the whole instruction, such as a URL or a Slack channel for requesting an increase. With the key unset, the gateway sends only the default message.

```yaml
admin:
  blocked_message: request an increase at https://go.example.com/claude-limits
```